**Q: New to Claude Managed Agents. My agent has to file tickets in Linear and also look things up in my own app. Do I build custom tools for both?**

Only for the second. For a third-party service such as GitHub, Linear or Slack, connect the agent through an MCP server. Each MCP server implies a credential, so plan for it early: a Linear MCP server needs a Linear API token, which is collected at session setup once the agent config is settled.

Custom tools are for the case where your own app must answer the calls, which matches your lookup. You define a custom tool with a name, a description and an input schema, and you write the handler code that responds when the agent calls it.